When an organization wants sessions on its Claude Code self-hosted runners to reach allowed hosts through one machine that it operates, the feature to set up is the self-hosted Agent Proxy. The same path handles the Anthropic API traffic of the runners themselves, apart from runners that register directly and periods of proxy rollback. You host it separately from the runners, on a dedicated Linux VM or in a Kubernetes pod, and then give the runners its address. This feature is in public beta and has limits to check first.